**The standard Claude tool use flow**

Tool use with Claude typically follows five steps:

1. The developer sends Claude a question along with the available tool schemas, which describe the tools.
2. Claude analyzes the request and decides that it needs a tool.
3. Claude responds with a tool use request containing the tool name and the required inputs.
4. The developer's server executes the tool function.
5. The developer sends the tool result back to Claude.